Live translation in the Claude mobile apps offers controls for replaying and muting during a conversation. To hear a translation again, touch and hold it, then tap "Read aloud." To mute, tap the microphone button. The feature translates an in-person conversation on one shared phone, showing each translation on screen and speaking it. It is in beta on Pro, Max, and Ultra plans, in Claude for iOS (iPhone only) and Claude for Android.